**Claude for Financial Services: an overview**

Claude for Financial Services is a GitHub repository, anthropics/financial-services, that supplies reference agents, skills and data connectors. Its README says the collection targets the financial-services workflows that Anthropic sees most: investment banking, equity research, private equity and wealth management.

The repository holds two kinds of components. The first kind is the named agent, which runs a workflow from end to end; Pitch Agent, Market Researcher and GL Reconciler are examples. Every named agent ships both as a Claude Cowork plugin and as a Claude Managed Agent template that is deployed via `/v1/agents`. The second kind is the vertical plugin, which bundles the underlying skills, slash commands and data connectors by financial-services vertical. A user who wants only `/comps`, `/dcf`, `/earnings` and the connectors can install vertical plugins without a full agent.

Everything is available, in the README's words, "two ways from one source." A firm can install the material as a Cowork plugin, or it can deploy it through the Claude Managed Agents API behind its own workflow engine. The system prompt and the skills are the same on both routes, and the firm chooses where the work runs.

The README sets limits on what the agents are for. Nothing in the repository constitutes investment, legal, tax or accounting advice. The agents draft analyst work product, such as models, memos, research notes and reconciliations, for a qualified professional to review, and every output is staged for human sign-off. According to the README, they do not make investment recommendations, execute transactions, bind risk, post to a ledger or approve onboarding. Users remain responsible for verifying outputs and for complying with the laws and regulations that apply to their firm.